A startup founder has filled in every setting for his team's new issue-tracker assistant and asks how to switch it on and keep it tied to his company alone. He is running the Linear × Claude Managed Agents bridge from anthropics/claude-quickstarts, which answers Linear @mentions with a Claude agent's reply.

He starts the server with `bun run dev`, visits `<url>/oauth/authorize` (where `<url>` is the bridge's public address) and approves. The page says "Agent installed." and the server logs:

```
[oauth] installed in "<name>" (<org-id>)
```

From that point, the Linear workspace that he approved owns the bridge. To pin it, he copies the organization ID from that log line into `LINEAR_ALLOWED_ORG_IDS`. The final check is to @mention the agent in an issue.